`auth.type` selects the kind of Bundle credential in the Claude Tag API (beta, Claude Enterprise organizations only). The API can add, update and delete four types: `bearer`, `basic`, `gcp_service_account_key` and `oauth2_jwt_bearer`. The chosen type's own fields sit beside `type` inside `auth`. A `basic` credential's `auth`, for instance, holds `type`, `username` and `password` at the same level.